**The `/export` command in Claude Code**

`/export` is a Claude Code slash command that quickly exports a conversation so that it can be shared. It arrived as a new command in Claude Code 1.0.44, released on July 7, 2025. A user types it at the Claude Code prompt:

```
/export
```

Running `claude --version` shows the installed version, which tells you whether your copy is 1.0.44 or later.